**Worked example: retrying a truncated response in the TypeScript tool runner**

A request for a long report can stop with `max_tokens` before Claude finishes. The beta tool runner in Anthropic's TypeScript SDK can resend that turn with a larger budget. Retrying a turn, meaning discarding the response and resending, is one reason to take over message history, which the runner otherwise maintains by appending assistant messages and tool results after each tool-call turn.

```typescript
const runner = client.beta.messages.toolRunner({
  model: "claude-opus-5-6",
  max_tokens: 1024,
  max_iterations: 10,
  tools: [getWeatherTool],
  messages: [
    { role: "user", content: "Give me a detailed weather report for every major US city." }
  ]
});

const MAX_TOKEN_CEILING = 8192;

for await (const message of runner) {
  if (message.stop_reason === "max_tokens") {
    const current = runner.params.max_tokens;
    if (current >= MAX_TOKEN_CEILING) {
      break;
    }
    const doubled = Math.min(current * 2, MAX_TOKEN_CEILING);
    runner.setMessagesParams((params) => ({ ...params, max_tokens: doubled }));
  }
}
```

`runner.params` exposes the current request parameters, and `setMessagesParams()` replaces them. In TypeScript, a call to `setMessagesParams()` or `pushMessages()` within the loop flags the state as modified. The assistant message and tool result of that iteration are dropped, and the following request is sent with your state.

Trace a run in which every response is cut off. The first request uses 1024 tokens. The truncated message isn't appended, so the second request repeats the same turn with 2048, then 4096, then 8192. A truncation at 8192 meets the ceiling, a value you choose yourself, and `break` ends the loop.

State changes only inside the `if`, so other responses follow the normal path and the loop can exit when no tool calls remain. `max_iterations: 10` supplies an outer limit.